**Questions and answers: what a team can expect from Legal Builder Hub setup**

These answers describe the cold-start-interview skill of the Legal Builder Hub plugin in the anthropics/claude-for-legal repository, which interviews a user and recommends community legal skills.

**Will skills be installed without approval?** The skill instructs Claude not to install anything without a yes. Each recommended skill is presented with its SKILL.md description, and the user selects which ones to take.

**What happens when a skill's bundled regulations or templates get old?** The interview writes a freshness policy into the practice profile. Under it, the skill-installer warns before running a skill once a time limit has passed. The limit is the tighter of two: the skill's `last_verified` + `freshness_window`, or the threshold that the user set in the interview.

**Can the setup be shared with colleagues?** A user who did not upload a registry list is offered a standalone policy note after the five profile questions. It holds the same content saved to the profile, namely the watched registries and update preferences. Teammates or a new builder can read it to learn which sources are trusted and how updates should be handled.

**Does an unusual practice have to pick the nearest category?** It does not. For work such as maritime law, military justice, tribal court practice or international arbitration, Claude is told to ask the user to describe the practice freely and to build the profile from that account. Template fields are flagged as filled, adapted or left empty, because the skill holds that a sparse but true profile is better than a forced fit.